On a calm day, an event planner who codes in Go on the side tests his storm-warning tool and gets back an empty list. He wonders whether "nothing to report" should be flagged the same way as "the lookup broke."

The `get_alerts` tool in the Model Context Protocol (MCP) weather server tutorial for the Go SDK keeps the two cases apart using `IsError`, a field on `mcp.CallToolResult` that marks a result as a failure. When the request to the National Weather Service fails, the tool returns "Unable to fetch alerts." with `IsError: true`. When the request succeeds but holds zero alerts, the outcome is a normal result, and `IsError` is left unset:

```go
if len(alertsData.Features) == 0 {
	return &mcp.CallToolResult{
		Content: []mcp.Content{
			&mcp.TextContent{Text: "No active alerts for this state."},
		},
	}, nil, nil
}
```

Here `alertsData` is the decoded API response. His empty list belongs in this second case.